**Q: I switched my Claude app's interface to German, but Claude still speaks French to me in voice chats. Shouldn't it follow the app language?**

It doesn't. Once you have chosen a language for Claude's voice mode, changing the app's display language leaves that choice alone. Before any choice is made, voice mode may begin in your device's language. The quickest change mid-conversation is to ask Claude to switch languages.

If your goal is to talk face to face with someone who speaks a different language, Claude's live translation on your phone is the feature for that. German and French, like all non-English voice languages, are in beta.